Claude Managed Agents activity is split across the two kinds of OpenTelemetry tracing on Claude Platform. Sessions API requests are recorded by SDK tracing (from the Anthropic SDK) and by API tracing (from the Claude API) alike. Managed Agents turns are different: only API tracing records them. Tools in a self-hosted sandbox go the other way and are recorded only by SDK tracing. A view containing turns and self-hosted sandbox tools therefore needs both kinds set up.